**Recipe: a `collect_outputs` helper for self-hosted Claude Managed Agents (Python SDK)**

This helper runs after an agent's turn ends on a self-hosted Claude Managed Agents server, where the Files API is in preview. It waits for the agent's output files to be stored, reports storage errors and saves the files. The `client` argument is an `Anthropic()` client pointed at the server.

```python
betas = ["managed-agents-2026-04-01", "self-hosted-files-2026-12-09"]
# The SDK has no type for session.files_synced
event_types: list = ["user.tool_result", "session.files_synced"]

def collect_outputs(client, session_id):
    synced = False
    for _ in range(60):
        events = client.beta.sessions.events.list(
            session_id, types=event_types, order="desc", limit=1, betas=betas
        )
        if events.data and events.data[0].type == "session.files_synced":
            synced = True
            break
        time.sleep(5)

    errors = client.beta.sessions.events.list(
        session_id, types=["session.error"], betas=betas
    )
    for event in errors.data:
        print(event)

    for file in client.beta.files.list(scope_id=session_id, betas=betas):
        if file.downloadable:
            with client.beta.files.with_streaming_response.download(
                file.id, betas=betas
            ) as content:
                content.stream_to_file(file.id)
    return synced
```

The first block polls every 5 seconds, at most 60 times, for `session.files_synced`. The server sends this event, which is itself in preview and subject to change, when a turn's outputs have been copied.

The second block sits between the wait and the download. Events of type `session.error` report outputs that the server was unable to store, and the request carries the same two betas.

The third block lists files scoped to the session, skips anything that isn't downloadable, and streams the rest to paths named by ID.

The helper never deletes the session, because deletion destroys the outputs. It returns `synced` so that the caller can decide. `False` can mean that the turn changed no outputs, or that copying is still under way. In that case, verify that every expected file was saved before deleting the session.